**Q: We're writing our own OTLP gateway. When it's overloaded, what should it return so the Claude API tries the spans again?**

Return `429` or a `5xx` status. The Claude API retries an OpenTelemetry span delivery later after a `408`, `429` or `5xx` response. It also retries after a timeout, an invalid address, or a connection, TLS or DNS failure.

The number of retries is limited, so a long overload can outlast them. Other failures get no retry: a `401`, `403` or `404`, for example, isn't tried again. Separately, a `400`, `406`, `415` or `422` answer to a gzip-compressed request causes an immediate resend without compression. Never shed load with a `3xx` redirect, because the API disables a destination whose endpoint redirects, and it also disables one whose deliveries all fail for 24 hours.